**Can I just strip `Authorization` and a bunch of other headers at the Agent Proxy to be safe? It only affects third-party sites, right?**

It reaches further than that. On the self-hosted Agent Proxy, stripping also applies to calls to the Anthropic API, so listing `Authorization` in `SELF_HOSTED_AGENT_PROXY_STRIP_HEADERS` means you have to register your runners directly. More generally, a stripped header is removed from every request the proxy decrypts, which can break a tool that depends on it. Limit the list to headers that no tool in your sessions needs.